The `mods` directory of the Claude Code repository, at https://github.com/anthropics/claude-code/tree/main/mods, holds the public source of some mods built into Claude Code. A mod is a plugin of JavaScript or TypeScript event handlers, called hooks, that changes how Claude Code looks and behaves. The directory includes `diff`, `agents-md`, `sec-default` and `telemetry`. Each is a complete plugin that comes with its hooks module and its tests. Only some of the built-in mods have their source published there.